A takedown dispute has ended, and the partner who handled it wants it off his working list. He hesitates, because he may need to look at the file again and does not want it erased.

The matter-workspace skill in the ip-legal plugin of Anthropic's claude-for-legal repository archives a matter on close and never deletes it. He runs the command with the matter's slug, its short name:

```
/ip-legal:matter-workspace close zenith-dmca
```

The skill tells Claude to log the close date in the matter's `history.md` and to move `matters/<slug>/` to `matters/_archived/<slug>/`, both under `~/.claude/plugins/config/claude-for-legal/ip-legal/`. A closed matter is no longer active, but it remains readable, which the skill says is for retention and conflicts purposes. If the closed matter was the active one, the `Active matter:` line in the practice-level CLAUDE.md is set to `none — practice-level context only`.